Bedrock, Vertex and Foundry users of Claude Code got a better prompt cache hit rate once dynamic content was taken out of tool descriptions, a change made in Claude Code 2.1.86. Users who run with `ToolSearch` enabled, including those with MCP tools configured, had already gained working global system-prompt caching in an earlier release, Claude Code 2.1.84.